**Smaller Claude models in Claude Code**

A smaller Claude model suits routine work in Claude Code, says Lydia Hallie of the Claude Code team in her July 7, 2026 article. Routine here means edits a user can describe precisely, mechanical changes, or questions about code that is already in context. "There's no reason to pay for capability the task doesn't need," she writes. For someone who has been on the larger model through a routine stretch, dropping down increases speed and typically reduces cost without affecting the quality of the output.